**Shopify in the business-pulse skill**

Shopify is one of the data sources that the business-pulse skill can read. The skill is part of Anthropic's small-business plugin, published in the GitHub repository anthropics/knowledge-work-plugins, and it produces a one-page snapshot of a business, called the pulse. From Shopify it pulls three things: orders, revenue and fulfillment status. The stated reason is that a commerce business should see its actual day in the pulse. The mapping for this source is kept in `reference/v2_sources.md`.